Homeowners' association members ask a neighborhood chatbot things like how tall a fence may be. The answer sits in one clause, but the developer includes the whole bylaws document in each Claude API request, and every uncached token of it delays the first word of the reply.

A better arrangement gives Claude a tool that returns only the page or the fields a task needs. The fence clause enters the context while the rest of the long document stays out.

One risk needs measuring. Claude may spend turns fetching content that it previously read inline, so a question touching fences, paint colors and permits could involve several lookups and extra calls. The eval should include such multi-part questions alongside simple ones before the tool is kept. Adding the tool edits `tools`, so the developer should introduce it between conversations.